A site reliability engineer is skeptical. Her team is about to write far more code with AI help, and she fears that more output will mean more bad releases to undo. She looks for a company that reported both volume and quality.

Anthropic's case study on Mercado Libre's use of Claude Code gives figures for Q2 2026, each compared year over year. Code submissions rose 110%, merged code rose more than 100%, and deployments rose nearly 75%. The case study says quality improved at the same time, with rollbacks, meaning releases that get reversed, down year over year. That direction is the part that speaks to her concern. These are the results Anthropic's case study reports for one company, Mercado Libre, in one quarter, and she should cite them that way.